**Q: A teammate says the 1-hour prompt cache is always cheaper with Claude Opus 5.6 and wants it on everywhere. True?**

That overstates it. In Anthropic's testing with Claude Opus 5.6, the 1-hour cache duration cut cost by about 20–25 percent, but that figure applies to tasks with long commands. Those are the tasks where the default 5-minute cache can expire while a test or command is still running. Writes to the 1-hour cache cost more, so the right duration depends on the workload. Choose the 1-hour duration when commands take longer than 5 minutes, and otherwise pick the duration that fits how your application runs.